A product designer on a bike-rental app is sketching what happens when a rider taps a link during a chat with the Zoom Virtual Agent. She needs to tell the iOS team which destinations are on the table and where the decision gets made.

According to the `virtual-agent/ios` skill in the partner-built Zoom plugin (in Anthropic's knowledge-work-plugins repository), URL behavior is handled in navigation delegates. The agent runs in a `WKWebView`, and the delegate code is where the app routes each link. The skill's integration model lists three options: `in-app`, `SFSafariViewController`, or the system browser.

Her sketch can assign each type of link one of those three destinations, and the developers then implement that routing policy in the navigation delegates. The older `openURL` command is deprecated, and the skill keeps it as a fallback only.